Cortex is the Claude-powered interface inside ADX Studio, Netomi's Agentic Digital Experience product for adapting a brand's website to each visitor. According to Netomi CEO Puneet Mehta, digital teams use Cortex to describe their business objectives in natural language, and Claude reasons through those objectives against the brand's products, policies and competing priorities. Before anything goes live, the teams can simulate how the experience would unfold for customers in different circumstances.